A Claude Enterprise member with the User, Admin, or Owner role is untouched by model restrictions placed on a custom role, since those restrictions bind only members whose role is set to "Custom." Such a member keeps every model the organization has enabled, limited only by the organization's maximum effort level for that model. To remove a model or lower its effort ceiling for these people too, and for Primary Owners, the change has to be made at the organization level of model access settings, which applies to all members.